Diego builds the admin screen for a restaurant group's supplier-ordering agent. Managers keep asking whether a given order check happened on its timer or because someone kicked it off, and he has been guessing from the time of day. Each deployment run in Claude Managed Agents (beta), listed by `GET /v1/deployment_runs`, answers this in its `trigger_context` field, which takes one of two shapes.

A run fired by the deployment's cron schedule has `type: "schedule"` and a `scheduled_at` timestamp:

```json
{
  "trigger_context": {
    "scheduled_at": "2019-12-27T18:11:19.117Z",
    "type": "schedule"
  }
}
```

A run started by creating a session directly against the deployment has `type: "manual"`, and that shape carries no `scheduled_at`. Diego's code reads `trigger_context.type` first, labels the row accordingly, and displays `scheduled_at` only for the scheduled case.